The ap-processor skill in Anthropic's Small Business plugin says that a Ramp or Expensify card charge must not be staged as a payable, meaning a bill still waiting to be paid. Such a charge is already paid. Claude is told to code card charges without staging them for payment, to hold them in a separate bucket, and to mention that in the summary. The skill's bad example processes the card feed and the bill inbox into the same payables list.